**`.worktreeinclude` in Claude Code**

`.worktreeinclude` lists gitignored files that Claude Code copies from your main repository into each new git worktree. It exists because worktrees are fresh checkouts, where untracked files like `.env` are missing by default. Patterns are written in `.gitignore` syntax:

```
.env
```

A file is copied only if it meets both conditions: it matches a pattern, and it is also gitignored.